A Claude API response that gets cut off can leave an assistant message with a thinking block, which holds Claude's reasoning, in last position. Before the next request, either follow that message with a `user` message, or delete it and retry with a larger `max_tokens`. Sending the history with that assistant message at the very end leads to a 400 `invalid_request_error`:

```text
messages.{i}: The final block in an assistant message cannot be `thinking`.
```